`test-fixtures/corpus/threads/INC-2011.md` is a file in Anthropic's GitHub repository anthropics/oncall-kit. Headed "INC-2011 — 2026-06-25 (FICTIONAL — test fixture)", it models a CI on-call investigation in thread form. An alerts bot reports `ci-failure-rate` firing at 14:38, and a responder named Priya Shah scopes the failure rate by pipeline for 6h versus yesterday with `sum(ci.test.failures) by (pipeline)`. She checks the releases feed and merges to ci/ paths in the last 2h, reads one full failure log, and names the root cause as a "runner image update env regression (second time)". The fix is to pin the image, and she resolves at +26m with metrics back to baseline.